**MCP Connector versus the Go SDK's `mcp` package: same thing?**

*I've seen both terms around the Claude API and have been treating them as synonyms.*

They address different setups. MCP Connector is the feature to look at when the MCP server is remote and the Claude API can reach it.

The package `github.com/anthropics/anthropic-sdk-go/v2/mcp` works on a session that your Go application opens itself, for instance by launching a server command through `mcpsdk.CommandTransport` from `github.com/modelcontextprotocol/go-sdk/mcp`. It wraps each tool from that session with `mcp.NewBetaTool(mcpTool, session)` so that the SDK's beta tool runner can use it, and your code keeps the session open until the runner is done.

The deciding question is reachability: for a remote server that the API can get to, start with MCP Connector.